Priya, a product manager at a travel booking company, is scoping a feature in which a support rep and a traveler take part in the same live session from two different web pages. Before she writes tickets, she wants the whole sequence laid out from start to finish.

The Zoom plugin's cobrowse-sdk skill, found in the partner-built section of Anthropic's knowledge-work-plugins GitHub repository, gives the typical Zoom Cobrowse SDK session lifecycle as five steps:

1. Initialize the SDK on the customer and agent pages.
2. Generate role-specific JWT tokens.
3. The customer starts a session and receives a PIN.
4. The agent joins using the PIN.
5. Session events track the connected, disconnected and end states.

In Priya's case the traveler is the customer and the rep is the agent. She can open one ticket per step, keeping in mind that the skill calls this the typical flow.